An immunology PhD student has a project concept that excites him, but he has not settled on a method and worries that the gaps make it too early to discuss.

The "Pitch an Idea" option of the scientific-problem-selection skill allows for gaps. The skill is in the bio-research plugin of Anthropic's anthropics/knowledge-work-plugins repository. After he gives a 1-2 sentence version, Claude's summary notes the general area of research and rephrases the idea to highlight its kernel, showing alignment and readiness to go into details.

Claude then asks for four things: "What exactly you want to do", "How you currently plan to do it", "If it works, why will it be a big deal" and "What you think are the major risks". The prompt invites him to answer "however briefly or even say where you are unsure", so he can state that his method is undecided.